# How to pull DeBank data with the tres-asset-balance-validation skill

The `tres-asset-balance-validation` skill, part of the TRES Finance plugin for Claude Code, checks TRES wallet balances against DeBank. These steps gather the DeBank side of that comparison.

**1. Load the key.** Claude reads `DEBANK_API_KEY` from the plugin's user config. The skill forbids asking the user to paste the key into the chat. When the key is absent or empty, Claude stops and displays:

> "DEBANK_API_KEY is not configured. Please add it via the plugin settings (obtain your key at https://cloud.debank.com)."

**2. Call two endpoints for each EVM wallet.** The requests run through bash. The `all_token_list` endpoint supplies token balances and spans every chain, so no `chain_id` is required. The `all_complex_protocol_list` endpoint supplies DeFi protocol positions (LP, staking and lending) together with the amounts of their underlying tokens.

```bash
# Token balances
curl -s -G \
  -H "AccessKey: ${user_config.DEBANK_API_KEY}" \
  --data-urlencode "id=$WALLET_ADDR" \
  "https://pro-openapi.debank.com/v1/user/all_token_list"

# DeFi positions
curl -s -G \
  -H "AccessKey: ${user_config.DEBANK_API_KEY}" \
  --data-urlencode "id=$WALLET_ADDR" \
  "https://pro-openapi.debank.com/v1/user/all_complex_protocol_list"
```

**3. Keep the address out of the URL string.** Both commands pair `--data-urlencode` with `-G`. The skill specifies this pairing so that the wallet address is never shell-interpolated into the URL string. The key travels in the `AccessKey` header.

**4. Pace the requests.** Between one wallet's requests and the next, the skill inserts a delay of 0.3 seconds. The pause is there to avoid 429 errors, which signal rate limiting.